# Help desk notes for files whose classification can't be read

Engineers at a shipyard ask the help desk why certain documents were refused when uploaded to Claude. The refusals come from the yard's AI security server, which Inference hooks (Claude Enterprise only) calls with a file frame when file checks (beta) cover an upload.

These frames show `sensitivity_labels.type` as `unreadable`: the file can hold a Microsoft Purview label, but something in the file itself kept Anthropic from reading one. The `reason` gives the desk its note:

- `encrypted`: encrypted or rights-protected, although some such files don't report this reason.
- `legacy_binary`: an older binary Office format with no readable label. Old files with a readable label arrive as `found`.
- `damaged`: the file is damaged.
- `too_large`: the label data, or the structure holding it, exceeds what the read allows. The organization's file size limit is unrelated.
- `null`: no other reason fits.